**Q: I've got an Allium query with joins across several chains plus USD pricing, and it needs debugging. I take it that's sql-expert territory in the Allium plugin?**

A: It is. The `sql-expert` agent in the Allium plugin for Claude writes, debugs or optimizes SQL against Allium's blockchain data. Its description says to trigger it "for anything beyond a single-table lookup," and gives examples: joins, CTEs (common table expressions), window functions, multi-chain logic and USD pricing. Your query matches three of those examples, namely joins, multi-chain logic and USD pricing, and debugging is one of the three tasks the agent is described as doing.